Midway through comparing speed changes for a Claude API workload, a developer may find that one decision rule needs revising. The revision is allowed, provided the reason is noted right next to the rule. Everything else about timing stays firm: rules and plan were recorded before anything was compared, and one stage's findings get written up before anyone looks at the following stage's. This ordering stops results from shaping criteria, and it governs the report file of a measured latency search, the staged comparison of many changes on an eval.